**Worked example: asking for a feedback summary with Claude Tag in Slack**

Claude Tag in Slack lets people in a Slack channel bring Claude into a problem by mentioning @Claude and handing it work. Anthropic illustrated the feature's general availability announcement with a thread in which a person named Mila asks Claude for a feedback summary. Her request can be followed from the prerequisites to the reply.

1. **The plan qualifies.** Mila's organization needs to be on a Team or Enterprise plan. Those are the plans on which Claude Tag in Slack became generally available once its public beta was over.
2. **An Owner does the setup.** Tagging depends on a Claude organization Owner having set the feature up, so this step comes before Mila's request.
3. **Claude is in the channel.** Mila writes in a channel that Claude has been added to, since those are the channels where people can tag Claude and assign it a task.
4. **Mila makes the request.** In a thread, she tags @Claude and asks for a summary of feedback.
5. **A checklist appears.** For a request tagged in a thread, Claude puts a checklist in that same thread and keeps it up to date.
6. **The result arrives.** Claude shares its result in the thread where the request was made. In Anthropic's illustration, the reply to Mila gives three top themes.